Create and continue are the two request forms of a message thread, the Claude Messages API beta (`message-threads-2026-08-12`) that stores a conversation briefly. Sent by hand from Python, they differ in three places:

| | Create | Continue |
|---|---|---|
| `thread` | `{"type": "create"}` | `{"type": "continue", "previous_message_id": previous_id}` |
| `system` | sent | left out, as is `tools` |
| `messages` | `history + new_messages` | `new_messages` |

Here `history` is your copy of the earlier turns and `previous_id` is the latest response id. The fixed fields match on both forms, for example `model="claude-opus-5-6"`, `max_tokens=16000` and `cache_control={"type": "ephemeral"}`.